**Warehouse costs grow after every sync**

A data engineer at an insurance firm loads Claude Enterprise costs into a warehouse each night. The job fetches the last few days again and merges rows keyed on date and product. Over time, the warehouse totals drift above what a fresh query shows.

The merge is the cause. In Claude Enterprise Analytics API cost and usage reports grouped by `product`, some usage and cost from the most recent hours can arrive with `product: null`, meaning no known product is attributed yet. A later data refresh assigns the product. The merge then stores that cost under its new product while the old null row stays in the table, so the same cost counts twice.

When requesting recent days again, replace the stored rows. The job should delete every row for the days it fetched, null rows included, and insert the new response in their place.